Did a person at Anthropic view one of our retained prompts or responses? An eligible Claude Platform organization can answer that question from its Compliance API Activity Feed, where each such view of covered content by an Anthropic employee shows up as an activity of type `anthropic_access`. These entries are written only when the capability behind them is enabled for the organization. That capability, an audit record of human access by Anthropic personnel, is called Access Transparency.